The **Sessions** tab in the Claude for Government web portal lists a user's active sessions and lets the user sign out of any of them remotely. Anyone with a Claude for Government account can use it. A session is created at every sign-in, whether that sign-in happens in a web browser or in one of the Claude applications, so both kinds appear in the same list.